Java developers looking for client-side MCP helpers to use with the Claude API will find them in a separate package from the core Anthropic Java SDK. With Gradle, getting them takes one line for the core library and one for the helpers, both pinned to the same release:

```kotlin
implementation("com.anthropic:anthropic-java:3.27.0")
implementation("com.anthropic:anthropic-java-mcp:3.27.0")
```

The second line installs the add-on named `anthropic-java-mcp`, which shares the `com.anthropic` group with `anthropic-java`.